A policy analyst who spends his days working through dense rulebooks asks whether any young company is applying AI coding tools to the problem of tangled regulation. One example appears in Anthropic's article of November 17, 2025, "How three YC startups built their companies with Claude Code." It reported that Vulcan Technologies, a member of the S25 batch of the startup accelerator Y Combinator, was using Claude Code, Anthropic's agentic coding tool, to tackle regulatory complexity. The work was aimed at two audiences, the government and industry. Vulcan Technologies was one of three startups Anthropic spoke with for the article, the other two being HumanLayer (F24) and Ambral (W25).